**Q: We need to swap the OAuth client on our published Claude directory connector. Can I edit it and delete the old client right away?**

Edit it, but keep the old client. For a listing with Anthropic-held client credentials, open its submission detail page in the developer portal at claude.ai/directory/manage and go to **Connection & authentication**. Click **Edit authentication** or **Author authentication**, whichever button appears there.

On a published listing, a new client ID doesn't take effect on your say alone, because it waits for a reviewer. The old client also has to keep working on your authorization server, since people who connected earlier signed in with it.